For the structure of a science lesson's vocabulary, misconceptions and look-fors, Claude is pointed to the schema in `references/lesson-json.md`. The science mapping of Anthropic's `k12-lesson-plan-creation` skill (GitHub repository anthropics/k12-teacher-skills) defers to that schema for these three kinds of content. In the lesson file `lesson.json`, the matching fields are named `shared.vocabulary`, `shared.misconceptions` and `shared.look_fors`.